# True or false: five claims about IP allowlisting for Claude

IP allowlisting lets an organization accept covered requests only from specific IP ranges that it trusts. Judge each statement before reading the answer.

**1. "The feature is final, so its settings won't change."**
False. It is in beta, available under your agreement with Anthropic (for example, the Commercial Terms of Service and the Service Specific Terms), and both settings and behavior can change during the beta.

**2. "It lowers the risk from a leaked API key."**
True. An attacker has a much harder time using the key, which can prevent data leaks and reduce the likelihood of being charged for abusive use.

**3. "The Claude Platform list also protects our Claude usage in Microsoft Foundry."**
False. Claude in Microsoft Foundry, Claude Models on Google Cloud, Claude in Amazon Bedrock, and Claude Platform on AWS all fall outside it.

**4. "A request to create a Claude Managed Agents session is checked, but the agent's own network traffic isn't."**
True. On Claude Platform, requests to the Agents, Sessions, Environments, Vaults, and Memory stores endpoints are covered, whether they carry an API key or a Workload Identity Federation token (a short-lived token used instead of a key). The agents themselves aren't covered, and neither is any networking in the Claude Managed Agents runtime.

**5. "In Claude Enterprise, listing the address that our proxy uses for `claude.ai` and `api.anthropic.com` is always enough."**
False. Cowork, Remote Tools, Claude in Chrome, and work across apps in the Office add-ins connect through `bridge.claudeusercontent.com`. A proxy that routes this host through a different address requires that address on the list as well.